**Organization-wide model toggles and effort caps in Claude Enterprise**

Organization-wide model limits in Claude Enterprise come in two forms. Each model can be turned on or off for everyone, with the exception of Haiku models, which are always available and can't be turned off. Each model can also be given an effort cap that applies to every member. Effort is how much work the model puts into a response, and higher effort costs more tokens. The organization's cap on a model is a hard upper bound, since no custom role can allow more than it.